The head of a business intelligence team is preparing a short training session. Her analysts use Claude, the company's data is cataloged in Informatica Intelligent Data Management Cloud (IDMC), and she needs an outline of what they can ask about that catalog.

The Claude marketplace listing for the Informatica plugin names four uses, which can serve as her outline:

1. Find governed data, such as certified tables and their owners.
2. Check sensitivity before querying, including which policies apply to a column.
3. Look up glossary terms and the datasets that implement them.
4. Get safe-usage guidance on which certified datasets to use and what usage restrictions apply.

Each use comes with one example prompt in the listing, which she can show to the team. The plugin requires an Informatica IDMC tenant and the Informatica Catalog Discovery connector.